**The `--on-work` flag and its script**

`--on-work` names the script that the `ant` CLI poller calls in the spawn-script setup of Claude Managed Agents (beta), where every session gets a self-hosted sandbox of its own. The poller runs on the host and claims work. For each work item it claims, it calls the script one time, and the script launches a sandbox that serves that single session. The sandbox can be on any platform.

```bash
ant beta:worker poll --on-work ./spawn.sh
```